While prototyping a static-site generator in a scratch folder on her laptop, Lucía approves dozens of file changes an hour from her agent. She trusts its edits and wants to move faster, yet she doesn't want every shell command to run unchecked.

The Claude Agent SDK's `"acceptEdits"` permission mode fits. It auto-approves file edits and common filesystem commands (`mkdir`, `touch`, `mv`, `cp` and similar) inside her working directories. Other Bash commands still follow the default rules: a call that needs approval and matches no allow rule goes to the `canUseTool` approval callback, and is denied if there is none.

She sets `permission_mode` to `"acceptEdits"` on `ClaudeAgentOptions` in Python; in TypeScript the field is `permissionMode` on `Options`. This is the recommended mode for agents that edit files on a dev machine, such as during prototyping or in an isolated directory.